**Four misconceptions about Claude Mythos 5, corrected**

**"Mythos 5 has larger limits or a higher price than Fable 5."**
The two names refer to one model. Claude Mythos 5 (`claude-mythos-5`) has the specifications and the pricing of Claude Fable 5. What sets it apart is the audience: it is offered for defensive cybersecurity work, solely to organizations verified through Anthropic's verification programs.

**"Mythos 5 is the latest Mythos release."**
The current Mythos model is Claude Mythos 5.2. A migration guide from Anthropic describes what changes on the move from Claude Mythos 5 to Claude Mythos 5.2.

**"Since Mythos 5 matches Fable 5, it matches Fable 5.2 as well."**
The match is partial. Claude Mythos 5 and Claude Fable 5.2 each have a 1M-token context window, a 128K-token maximum output, adaptive thinking that is always on, and `high` as the default effort. They part ways on price and recency. Claude Mythos 5 costs $10 for input and $50 for output per million tokens, and its knowledge cutoff is January 2026. Claude Fable 5.2 costs $8 and $40, and its cutoff is June 2026.

**"Batching lifts Mythos 5 to 300k output tokens."**
The `output-300k-2026-03-24` beta header does permit up to 300k output tokens on the Message Batches API, but for a named set of models: Claude Opus 5.5, Opus 5, Opus 4.8, Opus 4.7, Opus 4.6, Sonnet 5.5, Sonnet 5, Sonnet 4.6 and Haiku 5.5. Claude Mythos 5 does not appear in that set.